**Returning several pieces of text from a Kotlin MCP tool**

A forecast lookup produces a list of strings, one for each forecast period, and a Model Context Protocol (MCP) tool can send them back as separate text items. Each string is wrapped in `TextContent` by mapping over the list. The mapped list then becomes the `content` of the object that ends the handler lambda of `server.addTool`, which in the MCP Kotlin SDK (0.16.0) is `CallToolResult`. Here `getForecast` is the weather server's helper that returns `List<String>`.

```kotlin
val forecast = httpClient.getForecast(latitude, longitude)
CallToolResult(content = forecast.map { TextContent(it) })
```